Before a workshop, an instructor wants to know which tools participants must have on their laptops to try an autonomous app-building demo. The CLAUDE.md in Anthropic's archived riv2025-long-horizon-coding-agent-demo repository answers this in the first step of the onboarding flow it lays out for Claude Code, which is a set of quick version checks:

```bash
aws --version        # AWS CLI v2
docker --version     # Docker
cdk --version        # AWS CDK
gh --version         # GitHub CLI
node --version       # Node.js 18+
```

Claude Code is told to report which tools are ready and, if any is missing, to tell the user what to install before continuing. The second step is a question: "Would you like to deploy the Canopy demo app, or create a new project?" Deploying Canopy is Path A, and creating a new project is Path B.